Claude Code's `permissions.denyInsteadOfPrompting` setting, when set to `true`, denies a tool call that would have waited for the user's approval and lets the turn go on. It can be used together with Claude Code's auto mode. In that pairing, any call that would still need a permission prompt under auto mode is denied, so the session does not pause to wait for the user on that call.